"The block is bound to a different conversation" names a 400 error from the Claude API. It reports that a thinking block failed the prefix check, in which a model with preserved thinking, such as Claude Fable 5.1, compares returned thinking with the conversation that produced it. A request with `thinking.block_binding.prefix_mismatch_behavior` set to `"error"` (beta header `thinking-binding-controls-2026-08-01`) fails this way when a block does not pass. The message opens with the path of the first block that failed, so its beginning points to the spot in the request where the mismatch starts.